**I assumed every request in my Linked billing integration needs the beta header. Right?**

No. Linked billing, which lets customers pay for their Claude usage in your product through their own Claude organization, is in beta on the Claude API, and its beta header value is `user-profiles-billing-2026-10-01`. You need that header only on requests that include `billing_policy`, the request body field that selects who pays.

A request that omits `billing_policy` doesn't require the header. If you add `billing_policy` to a request, for example to bill a linked customer, send `user-profiles-billing-2026-10-01` as the beta header on that request.